Document work in medical writing and regulatory groups, and production pipelines in scientific computing, should not be made to wait on a Claude Science pilot. The first set of groups tends to request Claude Cowork and the Microsoft 365 add-ins, while scientific computing wants Claude Code for pipelines downstream of the analysis. Such requests typically arrive in the pilot phase, and parallel tracks are the approach recommended for them in Anthropic's Claude Science adoption roadmap.